**Finding the slow step in an agent run**

An insurance quoting agent sometimes takes far longer than usual. The team has scattered timing logs around its calls to Claude but cannot line them up with tool activity.

OpenTelemetry support on Claude Platform traces Messages API requests, tool uses and Managed Agents sessions using spans, the records that make up a trace. The spans come from two places. With API tracing, the Claude API sends spans to your observability platform for each model request and tool use that it runs. With SDK tracing, the Anthropic SDK emits spans in your application for each request it sends and each tool that its tool runner runs.

The team would look to SDK tracing for activity inside its own application, and to API tracing for the work that the Claude API performs.